It is Friday, and Amara, a tech lead, has last sprint's Claude Code numbers in a note. Her director wants a written summary relating them to what the team shipped.

The Claude Code ROI guide in anthropics/claude-code-monitoring-guide handles this with a `claude -p` prompt. The prompt tells Claude to use the Linear MCP, the server connecting Claude Code to Linear, to analyze team velocity, and it embeds Claude Code metrics as JSON. The guide's simplified example:

```bash
claude -p "Using the Linear MCP, analyze our team's velocity for the last sprint and combine with these Claude Code metrics:

{
  \"claude_code_sessions\": 42,
  \"total_cost\": 103.45,
  \"avg_session_duration\": \"28.5 minutes\",
  \"tool_acceptance_rates\": {\"Edit\": 0.81, \"MultiEdit\": 0.92}
}

Generate a comprehensive productivity report with visualizations."
```

Amara replaces the example's session count, total cost, average session duration and tool acceptance rates with her own figures. The last line asks for a comprehensive productivity report with visualizations.